A member's call through a Claude Enterprise MCP tunnel may be handled by the old Compose project or by the new one during part of a no-gap change on Docker Compose. In that method, a second project is started from the same directory while the first keeps running. The period in which both can serve begins at one event, the connection of the new project's tunnel client. That event belongs to step 3 of the procedure, "Start the new tunnel client".